**Migration note: moving an old bash tool integration to the current version**

An inherited Python codebase may still declare Claude's bash tool as `bash_20241022`. That version works only with the October 2024 Claude Sonnet 3.5 model, which is retired. Code written for it has two other telltale signs: it sends the `anthropic-beta: computer-use-2024-10-22` header, which that version needs, and it reaches the tool through the SDK's beta namespace, the only place the SDK exposes it.

The replacement is `bash_20250124`, the current version and the one that new integrations should use. It needs no beta header. All current Claude models accept it, as does every model going back to the retired Claude Sonnet 3.7. A request with the Python SDK looks like this:

```python
client = anthropic.Anthropic()

response = client.messages.create(
    model="claude-opus-5-6",
    max_tokens=1024,
    tools=[{"type": "bash_20250124", "name": "bash"}],
    messages=messages,
)
```

Here `messages` is the conversation so far. Update the follow-up calls as well as the first one, because the request that carries command output back to Claude includes the same `tools` list. In that request, `messages` holds the original user message, the assistant message containing the `tool_use` block (Claude's request to run a command), and a `user` message with a `tool_result` whose `tool_use_id` matches that block. The response is either another command for the same session or the completed answer, so the application keeps running commands and returning output for as long as `stop_reason` is `tool_use`.

During the migration, confirm that the codebase covers its side of the work. The bash tool is a client tool, and Claude's part ends at choosing the command. The shell process, the timeout and the safety checks all belong to the application.